After a platform engineer named Aiko tightened her agent's options by listing its setting sources explicitly, the file tools defined in her project's config file stopped appearing.

In the Claude Agent SDK, Model Context Protocol (MCP) servers, which connect an agent to external tools, can be declared in a `.mcp.json` file at the project root with a top-level `mcpServers` object:

```json
{
  "mcpServers": {
    "filesystem": {
      "command": "npx",
      "args": ["-y", "@modelcontextprotocol/server-filesystem", "/Users/me/projects"]
    }
  }
}
```

The path `/Users/me/projects` stands in for a directory on her machine. The file loads only when the `project` setting source is enabled. Default `query()` options enable it, which is why everything worked before her change. Once `settingSources` is set explicitly, it must include `"project"`. Aiko adds that value, and `.mcp.json` is picked up again.